Food-truck owners get a phone prompt before their agent books a pitch. Stale prompts stay open and booking jobs keep running after they stop mattering, because nothing in the client can cancel them.

The TypeScript reference custom tool loop for Claude Managed Agents gives each step, either confirming or running a call, its own `AbortController` under the key `${step.name} ${call.id}`:

```typescript
const task = new AbortController();
tasks.set(key, task);
start(task.signal).catch((error) => {
  if (task.signal.aborted) return;
  console.error(error);
  process.exit(1);
});
```

The signal reaches `approvedByUser(call.name, call.input, signal)`, `callTool(call.name, call.input, signal)`, `events.send` and the sleep between send retries. The first two are the developer's functions, and they should stop when the signal aborts. A task is aborted when its step is no longer needed, and all tasks are aborted when the loop ends. Errors from aborted tasks are ignored, while any other task error exits the process.